**What Claude can do on a desktop, by purpose**

For viewing the display, Claude has `screenshot` and `zoom`. Clicking is covered by `left_click`, `right_click`, `middle_click`, `double_click` and `triple_click`. Dragging and pointer work use `left_click_drag`, `mouse_move`, `left_mouse_down`, `left_mouse_up` and `cursor_position`, while `scroll` turns the wheel. Keyboard input goes through `type`, `key` and `hold_key`, and `wait` inserts a pause. Counted together, these are 17 actions, called member tools, and they make up the Claude API's computer use toolset `computer_toolset_20260801`.